"Delete" in the three-dot menu "···" deletes a custom Claude for iOS widget. Open the widget in Artifacts, tap "···," and tap "Delete." If the alert names a scheduled task, that task and its past runs are deleted as well, and chats from those runs can be deleted too. When you delete the widget's artifact somewhere else, also delete its task under Scheduled. Custom widgets, built by Claude in a chat, are in beta on the Pro, Max, and Ultra plans.